**Q: My MCP server is a local Python script that needs a couple of environment variables. What's the command to evaluate it?**

The harness in Anthropic's mcp-builder skill handles a local server over the stdio transport and launches it for you, so do not start it manually. The basic command is:

```bash
python scripts/evaluation.py -t stdio -c python -a my_mcp_server.py evaluation.xml
```

Here `-c` names the command that runs the server and `-a` supplies that command's arguments. Environment variables go in `-e` flags in `KEY=VALUE` form, one flag for each variable:

```bash
python scripts/evaluation.py \
  -t stdio \
  -c python \
  -a my_mcp_server.py \
  -e API_KEY=abc123 \
  -e DEBUG=true \
  evaluation.xml
```